A production supervisor reads the last line of the overnight run before walking into the morning meeting. If it says the dashboard is current, she will put it on the screen and people will act on it.

That is why the `morning-plant-pulse` skill, part of the Claude for Manufacturing plugin, is strict about one word. It tells Claude to say "updated" only when the publish returned a URL in that same run. The skill's reasoning is that "updated" without such a URL has told the meeting to trust a page nobody rebuilt.

Three other words are off limits: "shared," "scheduled" and "posted." The dashboard stays private until the user shares it, and the pulse never shares it. A successful run ends like this: *"Updated **Fairview: Operations Command Center**, `<url>`. Private to you until you share it."*